Claude Haiku 5.5, Claude Sonnet 4.6, 5, 5.5 and 5.6, Claude Opus 4.6, 4.7, 4.8, 5, 5.5 and 5.6, Claude Fable 5, 5.1 and 5.2, and Claude Mythos Preview, 5, 5.1 and 5.2 can have a summary written while turns keep flowing, though not every platform carries every model. The capability is offered on Microsoft Foundry, Claude Models on Google Cloud (Google managed), Claude Platform on AWS, Amazon Bedrock and the Claude API. Bedrock's `bedrock-runtime` exposes it via InvokeModel, taking the beta in the request body. It is background compaction, a beta enabled by `compact-2026-09-04`.